**Q:** My Claude Managed Agents config has five separate `enabled: false` lines and it feels backwards. Can I flip it so that tools are off unless I name them?

**A:** Yes, with `default_config`. In the `agent_toolset_20260401` toolset of Claude Managed Agents (beta), that object sets the baseline for every tool, and the per-tool entries in `configs` override the baseline. Set `default_config.enabled` to `false`, then switch on what the agent needs:

```json
{
  "type": "agent_toolset_20260401",
  "default_config": { "enabled": false },
  "configs": [
    { "name": "bash", "enabled": true },
    { "name": "read", "enabled": true },
    { "name": "write", "enabled": true }
  ]
}
```

Here `bash`, `read` and `write` are enabled, and the other five tools stay off.